**The MCP Inspector's OAuth flow for protected servers**

The OAuth flow in the MCP Inspector starts on its own when a protected HTTP MCP server answers a connection attempt with `401`. The Inspector runs the flow and then retries the connection. As a result, a developer does not have to set up authorization in advance and can point the Inspector at the protected server's URL directly.